The built-in safety check belongs to Claude Code, which runs the sessions in Claude Desktop on 3P. It reviews Claude's actions in Auto mode when the model provider doesn't. The check ends for all organizations on February 16, 2027, at 10 AM Pacific Time (18:00 UTC). Announcements about the change call it "client-side checks", and they use "server-side checks" for the review that the provider performs.